A clinical law professor wants her students to learn to build tools with AI and asks whether Anthropic supports that kind of teaching or public interest work. On October 28, 2026, alongside its artifacts for Claude for Legal (interactive tools such as trackers and dashboards), Anthropic said it was funding two groups: public interest organizations building artifacts for access-to-justice work, and legal education programs teaching future lawyers to build with Claude. Anthropic said the access-to-justice effort builds on the Oxford Justice Innovators Programme. That is its 12-month program, run with the Oxford Institute of Technology and Justice and Microsoft, which supports up to 10 innovators who are expanding access to justice.